The hiring-screener skill in Anthropic's Small Business plugin illustrates its scoring with a candidate who gets 3, 3 and 2 on criteria weighted 35, 25 and 20, plus dashes (cannot assess) on criteria weighted 15 and 5:

```
35 × 3/3  = 35.0
25 × 3/3  = 25.0
20 × 2/3  = 13.3
                    73.3 points earned
Assessed weight     80  (100 less the 20 behind the two dashes)
Reported score      73.3 ÷ 80 = 92
```

The skill says always to show assessed weight beside the score, because 92 on 80 differs greatly from 92 on 100, and the gap is the questions worth asking.